# Decision guide: when a connector cannot supply everything

A connected system does not always return all the data that a month-end close requires. The month-end-prep skill in Anthropic's Small Business plugin names a specific fallback for several such cases.

**If the ledger is MYOB,** expect the profit and loss statement (P&L), accounts receivable and payable balances, and sales totals. Bank balances are not supplied, so the bank side of the close comes from a statement upload. For NetSuite, which the skill describes as common at the larger end of the segment, it lists no such gap: the P&L and register come via reports and SuiteQL.

**If the ledger is Zoho Books,** the connection yields invoices, expenses, purchase orders, customer payments, and bank and cash balances with an uncategorised count per account. It lacks a bill object, a bank-transaction feed and report endpoints. The P&L and the bank statement therefore come as exports, and the file zoho-books-reconcile.md holds the mapping.

**If the Shopify payout read fails** because the connector's scopes exclude Shopify Payments, run the orders-to-revenue reconciliation anyway. The payout-to-bank reconciliation either takes the payout report that the owner exports from Shopify or is listed as not reconciled this month, and Claude is told to state which.

**If payroll runs on QuickBooks Payroll,** the call `qbo_payroll_get_company_last_payroll_run` returns the most recent run with its totals. Runs from earlier in the month are in the payroll summary export. The field names should be confirmed before the first close.

Across all these cases the skill keeps one standing rule: never invent a number. An unavailable source is named as unavailable in the close packet, which gets forwarded to accountants and lenders.